**The `peer-video-state-change` event (Zoom Video SDK for Web)**

`peer-video-state-change` reports that a remote participant's video state changed, with a payload of `{ action, userId }`. The Zoom plugin's guide to the Zoom Video SDK for Web marks it "CRITICAL". For `action` equal to `'Start'`, the handler attaches the video at `VideoQuality.Video_360P` and appends the returned element to the DOM. For `'Stop'`, it detaches the video and empties the container.

```javascript
client.on('peer-video-state-change', async (payload) => {
  const { action, userId } = payload;

  if (action === 'Start') {
    const element = await stream.attachVideo(userId, VideoQuality.Video_360P);
    document.getElementById(`video-${userId}`)?.appendChild(element);
  } else if (action === 'Stop') {
    await stream.detachVideo(userId);
    const container = document.getElementById(`video-${userId}`);
    if (container) container.innerHTML = '';
  }
});
```